# Comparison: ways to keep a long Claude API conversation small

Every size control acts at a particular time and place, and under preserved thinking that decides whether it counts as an edit. Preserved thinking is the check that matches each `thinking` block to the conversation the client sent before it. It runs on Claude Fable 5.2 and 5.1, Claude Mythos 5.2 and 5.1, Opus 5.5+, Sonnet 5.5+ and Claude Haiku 5.5.

| Technique | When and where it acts | Counts as an edit? |
|---|---|---|
| Truncating tool output, downscaling an image | Client, before the content is first sent | No |
| Context editing: tool-result clearing | Server, on content already sent | No |
| Context editing: thinking clearing | Server, on content already sent | No |
| Server-side compaction | Server, on content already sent | No |
| Trimming an old tool result | Client, after sending | Yes |
| Cap on user-turn images | Client, after sending | Yes, at each crossing |

The client's opportunity is ingestion. Outputs are cut, images shrunk and document tokens counted ahead of the first request that carries them, and the client leaves them alone afterwards. Later reductions belong to the server-side features.

Images have a ranked order. Downscaling at ingestion leads, because it alone loses nothing and lets the whole image history stay. Next comes returning generated or fetched images inside `tool_result` blocks, where tool-result clearing can reach them. A client-side cap is reserved for cases that cannot avoid one.

An application that needs the last row should limit how often it pays. The set of stripped images is derived deterministically from the append-only history, and stripping overshoots to the cap minus a headroom. The edit then happens once every N images instead of on each request, and every occurrence still forfeits the reasoning that follows it.